**How Claude paces itself: the countdown and its limits**

On the Messages API, a developer can attach a task budget to an agentic loop, the series of requests in which Claude reasons, calls tools and reads their results. The feature is in beta, requires the `task-budgets-2026-03-13` header, and works on supported models including Claude Opus 5.6 and Claude Sonnet 5.6. The server inserts a countdown marker into each request, showing how many tokens are left, and the model plans its remaining work against it.

Because the server keeps count, the client has little to do. The approach that preserves prompt caching is to fix the budget on the initial request and leave it unmodified afterward. The marker itself is injected anew on each request and does not match from one request to the next. One case needs client input: code that compacts or rewrites the history passes `remaining`, updating it only when history is replaced.

The countdown covers thinking tokens too. With adaptive thinking, where Claude chooses how much to think, a supported model such as Claude Opus 5.6 thinks less as the allowance falls. The effort parameter works alongside this. Effort determines how deep the reasoning on a single step goes, and the budget determines how much ground the loop covers in total.

Pacing is not enforcement. The budget is a soft hint, and Claude Opus 5.6 may occasionally run past it when completing the current action is less disruptive than abandoning it. A firm bound on cost or latency comes from adding a reasonable `max_tokens`, the absolute ceiling that stops runaway generation, while `task_budget` serves as the target.

The two numbers measure different spans. `max_tokens` applies to each request separately, and the budget applies to the loop as a whole. For that reason the API imposes no ordering between them, and either can be the larger.